**Q: When Claude in Office searches or opens a web page, what does our OpenTelemetry collector record about the request?**

See `tool.input`, a content attribute on the Claude for M365 add-in's `agent.tool_execution` span. It holds the serialized tool input, truncated per the attribute size cap.

For `web_search` and `tool_search_tool_bm25`, it holds the `query`. For `web_fetch`, it holds the `url_host` and the full `url`, including any query string. The URL has no user name, password, or part after `#`, and the values of seven specific query parameters are replaced by `REDACTED`. Text that is not an `http` or `https` address gets no `url`, and its `url_host` is `unknown`.

Web fetch and tool search run only with a Claude account sign-in.